An engineering manager has to draw up a roadmap for an agent that will take over expert work, and he wants to know in what order another team did it. Outtake built its Recon Agent, an autonomous cyber investigator on Claude, in roughly four stages, according to Anthropic's July 2026 article.

The first stage was to become the expert: engineers ran real investigations themselves. The second was to prototype in Claude Code. The third was to graduate to a production-grade harness, the Claude Agent SDK; a harness is a supportive environment of memory, tools, skills, and guardrails. The fourth was to build a tight iteration loop driven by evals, meaning evaluations of the agent across test scenarios.

Every stage served one purpose: understanding what a good investigation looked like, then progressively handing that judgment to the agent.